**Q: I used to see prices in Claude Code's model picker in gateway sessions, and one didn't seem to match the model. Was that real?**

That matches older behavior. Before Claude Code v2.1.206, sessions on Claude Platform on AWS and gateway sessions showed Anthropic list prices in the `/model` picker, and a row could display the price of a different model than the one it selected.

Now prices appear when Claude Code talks to the Anthropic API, directly or through an LLM gateway proxying it, and the price belongs to the model the row selects. Rows show no price on third-party providers or the Claude apps gateway. The price is a display label that doesn't change billing.